"Half the settings are missing, and the buttons on one page don't respond," writes Omar, a bookkeeper who was recently given some administrative duties at his construction firm. The firm delegates admin access through custom roles on Claude Enterprise, and what he describes is the expected result.

A member whose admin permissions come from a custom role sees only the sections of Organization settings that those permissions cover. Everything else is hidden from their settings. Where the role gives view access, the page appears as read-only with its controls disabled, which explains the unresponsive buttons.

An Owner can confirm Omar's intended access by checking his group assignments on the Members page and then the roles that those groups are assigned to on the Roles page. If he needs to change something on that page, view access isn't enough, and his role has to be adjusted.